Eval results stored in some layout other than `.claude/hillclimb/<flow>/` can still become a hillclimb report. The developer writes a function that reads the existing data and builds a dict conforming to the hillclimb state schema (v2), whose required top-level fields include `metrics`, `variants` and `examples`. Calling `render.render(state)` directly on that dict does the rendering, and `build-report.mjs` shows the one-line form. A function written for this purpose is a custom adapter.